# Worked example: Workforce Identity sign-in with Okta for Claude Desktop on 3P

An administrator deploys Claude Desktop on 3P (Claude Desktop with third-party inference) on Google Cloud's Agent Platform, formerly Vertex AI. Employees authenticate with Okta and have no Google accounts. She chooses these values, with angle brackets marking her own:

```text
inferenceProvider                    vertex
inferenceVertexProjectId             your-gcp-project
inferenceVertexRegion                us-east5
inferenceVertexWorkforceAudience     <workforce-pool provider audience>
inferenceVertexWorkforceOidc
    clientId                         <client ID of the desktop app registration>
    issuer                           https://idp.example.com
    redirectPort                     8400
```

**The audience.** Once `inferenceVertexWorkforceAudience` (since 1.10628.0) is set, the app signs users in at the company's identity provider (IdP) and performs a GCP STS token exchange instead of using a Google identity. She omits `inferenceVertexWorkforceUserProject`, so STS billing and quota fall to `your-gcp-project`, the Vertex project ID.

**The IdP object.** `inferenceVertexWorkforceOidc`, also available since 1.10628.0, describes the OpenID Connect provider whose ID token the app exchanges at GCP STS. `clientId` is the one attribute marked required. It identifies the desktop app registration, a public client that uses PKCE. She leaves out `scopes` and gets `openid profile email offline_access`.

**The port.** Without `redirectPort`, the app picks a free loopback port at every sign-in. Okta demands an exact port match, so she fixes the port at 8400, an arbitrary choice, and registers `http://127.0.0.1:8400/callback` in Okta. On Entra ID she would leave the attribute unset, since Entra accepts any loopback port.

**The host.** `redirectHost` accepts `127.0.0.1` or `localhost`. Her registered URI uses the numeric address, so `localhost` would be wrong here. It belongs only where the IdP's registered redirect URI specifies it, which would read `http://localhost:8400/callback` in this setup.